**Creating, finding and archiving tunnels from TypeScript (beta)**

Adding a tunnel means a POST to /v1/tunnels, and a GET on that same path reads the collection as a `BetaTunnelsPageCursor`. One tunnel is fetched with GET /v1/tunnels/{tunnel_id} and archived with POST /v1/tunnels/{tunnel_id}/archive. Adding, fetching and archiving all hand back a `BetaTunnel`. The Anthropic TypeScript SDK names these operations `create`, `list`, `retrieve` and `archive` on the beta resource `client.beta.tunnels`.

```ts
client.beta.tunnels.create({ ...params })             // POST /v1/tunnels
client.beta.tunnels.list({ ...params })               // GET /v1/tunnels
client.beta.tunnels.retrieve(tunnelID, { ...params }) // GET /v1/tunnels/{tunnel_id}
client.beta.tunnels.archive(tunnelID, { ...params })  // POST /v1/tunnels/{tunnel_id}/archive
```